**Tracing an edit to the domains that scientists can reach**

At a materials research institute, a chemist reports that a database site seems to have dropped off the domains permitted in the standalone Claude Science desktop app. Hana, who supports the team, wants to know whether the shared list was edited.

The Compliance API activity feed, `GET /v1/compliance/activities`, records such edits. Within a `ClaudeOrganizationSettingsUpdated` activity, an entry in `updates` with the type `claude_science_network_allowlist_changed` means the hostnames on the organization's network allowlist for the app were changed. Comparing its `previous_value` with its `current_value` shows Hana what moved.

One condition matters for her diagnosis: the organization's allowlist applies to members while the organization manages it. Changes to that management setting are logged under a separate update type, `claude_science_managed_network_allowlist_enabled`, so Hana should read both kinds of entry.